Giving a containerized Zoom Meeting SDK bot its settings and the host's PulseAudio takes two volume mounts: `./config.txt` goes to `/app/demo/bin/config.txt`, and the host's `/run/user/1000/pulse` directory appears at the same path inside the container.

```yaml
    volumes:
      - ./config.txt:/app/demo/bin/config.txt
      - /run/user/1000/pulse:/run/user/1000/pulse
```

The environment carries `PULSE_SERVER=unix:/run/user/1000/pulse/native`, and networking is set to `network_mode: host`. In the Linux reference of the Zoom plugin (partner-built, anthropics/knowledge-work-plugins), this is the `meeting-bot` service of a version '3.8' Docker Compose file.